The transparency log endpoints of the Claude Compliance API give the bare 404 `Not found` an additional meaning. Across the API, this `not_found_error` normally signals that the request carried no accepted credential or that the path does not exist. On these endpoints it can also appear when the key is valid, and in that case it can mean there is no log that the calling key can read.